# Setting up, looking up and archiving tunnels in Python

Archiving a tunnel is a POST request to /v1/tunnels/{tunnel_id}/archive, and the response is a `BetaTunnel`. That same type comes back when a tunnel is set up with POST /v1/tunnels or looked up with GET /v1/tunnels/{tunnel_id}. A GET to /v1/tunnels lists tunnels and produces a `SyncPageCursor[BetaTunnel]`. Python developers reach these beta operations in the Anthropic Python SDK as `archive(tunnel_id)`, `create(**params)`, `retrieve(tunnel_id)` and `list(**params)` on `client.beta.tunnels`.

```python
tunnels = client.beta.tunnels   # client is the SDK client
tunnels.archive(tunnel_id)    # BetaTunnel
tunnels.create(**params)      # BetaTunnel
tunnels.retrieve(tunnel_id)   # BetaTunnel
tunnels.list(**params)        # SyncPageCursor[BetaTunnel]
```